**Q: Running Claude Opus 4.8 as the worker model. Which advisors should I keep out of the dropdown in our internal tool?**

Leave out `claude-opus-4-6`, `claude-sonnet-5`, `claude-sonnet-4-6` and `claude-haiku-5-5`. A Claude Opus 4.8 executor (the top-level model in an advisor tool request, a beta feature) accepts none of them, and the same goes for a Claude Opus 4.7 executor.

Both executors share one list of 13 advisors for the dropdown:

- Claude Mythos 5.2, 5.1 and 5
- Claude Fable 5.2, 5.1 and 5
- Claude Opus 5.6, 5.5, 5, 4.8 and 4.7
- Claude Sonnet 5.6 and 5.5

Opus 4.8 and Opus 4.7 can therefore advise each other in either direction. Any advisor outside these 13 produces a `400 invalid_request_error` naming the pair.